**I disabled Claude in a Slack channel, but the audit event doesn't mention `enabled`. What am I missing?**

The Activity Feed uses its own names for Claude Tag settings. When a setting changes on a Slack channel or workspace, the `ccr_agent_updated` event lists it in `updated_fields`, translated as follows:

| Claude Tag setting | Listed as |
| --- | --- |
| `enabled` | `slackbot_version` |
| `instructions` | `system_prompt_addendum` |
| `model` | `default_model` |
| `environment_id` | `default_environment_id` |
| `guest_policy` | `guest_policy` |
| `reply_mode` | `self_sleep` and `wake_level` |

Look for `slackbot_version` in your event. Only `guest_policy` keeps its original name, and every change to `reply_mode` lists both of its feed names together. The Claude Tag API is in beta and is available only to Claude Enterprise organizations.